**Devices that receive no settings from Claude for Government**

When a device gets no settings from Claude for Government, the end of its `bootstrapUrl` value is worth checking. The documented address finishes with this path:

```text
/gateway-api/user/bootstrap
```

A value that lacks the `user` segment and ends in `/gateway-api/bootstrap` points at an address that no longer exists. It was taken away in release 2026.11.10.1, which listed the removal as breaking, and affected devices need their `bootstrapUrl` changed to the documented address.